**Q: I've already tried the playground mods with `--plugin-dir`. How do I install them properly, and what's the marketplace called?**

The marketplace name is `claude-code-playground-mods`. From inside the `claude-code/mods` folder of a clone of the anthropics/claude-code-playground repository, add that folder as a local marketplace, then install each mod you want:

```bash
claude plugin marketplace add ./
claude plugin install token-weather@claude-code-playground-mods --scope user
```

The first command registers the current folder, so it has to be run from `claude-code/mods`. The second installs `token-weather` with `--scope user`, naming the mod before the `@` and the marketplace after it. These mods, which are Claude Code plugins with a hooks module, need Claude Code 2.1.287 or later. The Claude Code plugins documentation explains marketplaces and how to review a plugin before installing it.